# Worked Example: Reviewing Two Lines of Landing Page Copy

Suppose a marketer passes two lines to the marketing-claims-review skill from the product-legal plugin in Anthropic's claude-for-legal repository. The command accepts either pasted copy or a file path.

```
/product-legal:marketing-claims-review
Revolutionary.
50% faster than [competitor].
```

**Standards come first.** The skill has Claude open `~/.claude/plugins/config/claude-for-legal/product-legal/CLAUDE.md` and read `## Marketing claims`. That heading supplies the company's comparative claims policy (allowed with substantiation, discouraged or never), the substantiation standard a claim must meet before it ships, and the claims commonly rejected in the past.

**Each claim is then extracted and classified.** The five labels are puffery, factual, comparative, implied and absolute. The skill lists "Revolutionary" as a vague, subjective assertion with no measurable content, and says that whether such a phrase is actionable depends on jurisdiction, context and audience. It lists "50% faster than [competitor]" as a specific factual claim, and naming a competitor makes the line comparative too.

**The non-puffery claim gets a substantiation check.** Claude is to ask what this exact claim needs: who took the measurement, when, how large the sample was and whether the basis was apples-to-apples. Comparative claims, like implied ones, receive heightened scrutiny. If the company policy is "never", the line is flagged. Claude is also to confirm that the standards are current, as endorsement and review guides were recently updated and keep evolving, according to the skill.

**Citations are limited to what the quoted lines raise.** Neither line contains an endorsement, testimonial or influencer content, so the Endorsement Guides (16 CFR Part 255) stay out. Sector regulators and disclosure-overlay rules are likewise omitted unless the copy implicates the sector or triggers the overlay.

**The result** is a call on each claim, a suggested fix for the non-puffery claim and, for copy short enough, a suggested revision.